Over several months, Hye-jin connected Claude Code to six outside services for different client projects. This week she is only refactoring a date-parsing module and uses none of them, yet all six are still switched on.

Those connections are MCP servers, which are how Claude Code reaches systems that have no command-line interface. They aren't free to leave running. Every connected server contributes its tool names and its instructions to the context, the material Claude holds during a session, so six idle servers take up room that has nothing to do with date parsing.

The fix is in the `/mcp` panel. Hye-jin types `/mcp` in her Claude Code session and turns off the servers the current work doesn't need, leaving on only those she expects Claude to use.